Two tickets sit in the backlog of a museum's collections software. One asks for visitors to see Claude working through a question about a painting before the reply appears. The other asks for a staff assistant that queries the loans and storage databases over a long conversation. The developer wonders whether one starter project covers both.

Both use thinking on the Claude API, the work Claude does before it answers, but Anthropic has a separate example for each.

- The visitor ticket matches "Streaming thinking summaries", which shows a summary of Claude's thinking as it arrives, and then the answer. The text is a summary, not raw thinking.
- The staff ticket matches "Build an agent that thinks across tool calls", a small inventory agent that reasons between tool calls and keeps its reasoning across turns. Thinking blocks must be sent back during the tool loop.